Use `ant beta:sessions:events stream` to watch a Claude Managed Agents session as it runs. Given the session's `id` in `--session-id` and the flag `--format jsonl`, this `ant` CLI command writes each event to stdout at the moment it arrives, so progress is visible before the agent has finished replying.

```bash
ant beta:sessions:events stream --session-id session_01JZCh78XvmxJjiXVy3oSi7K --format jsonl
```